Business owners who track labor by job need to see how much paid time is attached to no job at all. Hours without a job assignment are therefore placed openly in unallocated labor when wages are allocated across jobs. If that bucket grows large, its size is a finding worth bringing to the owner. Claude works this way under payroll-prep, the skill in Anthropic's small-business plugin whose Books Sync reference sets out the job costing rules.